**Where does the cache setting for the advisor model go?**

*I know cache breakpoints in the Claude API. With the advisor tool there's a second model that has a prompt of its own. How do I get that one cached?*

Put a `caching` field on the advisor tool definition. Its value has the same shape as a cache breakpoint, so it will look familiar:

```json
{
  "type": "advisor_20260301",
  "name": "advisor",
  "model": "claude-opus-5-5",
  "caching": {"type": "ephemeral", "ttl": "5m"}
}
```

The field controls caching for the prompt of the advisor, the higher-intelligence model that the executor model consults for planning in this beta tool. Each advisor call then writes a cache entry, and later calls in the conversation read the stable prefix. The field is optional, and when it is omitted the advisor prompt is not cached.